Traffic checks follow the save when you enable an IP allowlist (beta) for a Claude Platform or Claude Enterprise organization. Look in your applications for 403 `permission_error` responses, which can point to an address missing from the list, and add any address you missed. Two timing details make a single look insufficient: changes can take up to 15 minutes to apply, and some jobs run only daily or weekly.